**Layout-fork by item count (build-mcp-app)**

"Layout-fork by item count, not by tool count" is a recommendation in Anthropic's build-mcp-app skill for MCP apps, servers whose tools render widgets in chat. When one use case is "show one result in detail" and another is "show many results side-by-side", the skill says not to create two tools. A single tool accepts `items[]`, and its widget chooses the layout:

- `items.length === 1` gives a detail view.
- `> 1` gives a carousel.

According to the skill, this keeps the server schema simple and lets Claude decide the count naturally.